**Q: I've customized my Claude Code keybindings heavily. Does agent view ignore all that and use hardcoded keys?**

It doesn't ignore them. Agent view, the screen for background sessions that you open with `claude agents`, follows your `keybindings.json` for the shortcuts that have an action in the `Agents` context.

`Ctrl+G`, which opens the dispatch prompt in your `$VISUAL` or `$EDITOR`, is customizable too, but through a different context. It follows the `chat:externalEditor` binding in the `Chat` context, so look there rather than under `Agents` when you want to change it. Pressing `?` inside agent view shows shortcuts in context. The feature is in research preview, and its keyboard shortcuts may change as it evolves.